To cancel a stream in Anthropic's Rust SDK, a program drops it. That holds for every stream that the `anthropic` crate's conventions cover, and those include `auto_pager()` and `pages()`. While a stream is alive it can be treated as a `Stream`, since all of them are `Stream`s too. The way the anthropic-sdk-rust `CLAUDE.md` says to read one is `try_next().await?`.